Wanting a pixel pet for her daughter's handheld, a nurse who codes as a hobby has no idea how programs on it read key presses, draw text or hand control back when they finish. She needs a small working program to learn from.

The cardputer-buddy skill in the cwc-makers plugin, which covers app work on an M5Stack Cardputer-Adv after provisioning, recommends cribbing from `buddy/device/apps/hello_cardputer.py` in the local `build-with-claude` clone. The skill describes that file as the smallest example of keyboard polling, font and exit conventions, which are the three things she was missing. She can model her new MicroPython app on it, save the result as a `.py` file in `buddy/device/apps/`, and push it without re-flashing. The launcher `main.py` then lists it as a menu entry on the next boot.